At a chain of cooking schools, the team behind a recipe assistant accepted new terms for its Claude Console workspace of apps. A week later its developer notices a settings switch that will not move, and the team building the class-booking bot asks whether its events are now captured too.

The recipe team's organization is a linked organization, one of several under a Claude Enterprise parent. Accepting the Enterprise Frontier Safeguards (EFS) and Enterprise Data Controls terms turned on the Compliance API there and began recording its activity. The effect stops at that organization: the parent and the booking team's sibling organization are unchanged.

The stuck switch is expected. On the Console's Compliance page, `platform.claude.com/data-controls/compliance`, the **Compliance API** toggle is locked on, and the organization has no way to turn it off itself.